`/v1/organizations/plugins/{plugin_id}/versions` is the Plugins API path for one plugin's versions in a Claude Enterprise organization. A `GET` on it returns the version history, and a `POST` uploads a new version. Appending a version narrows the request: `GET /v1/organizations/plugins/{plugin_id}/versions/{version}` looks up that single version, and `GET /v1/organizations/plugins/{plugin_id}/versions/{version}/content` downloads the files that the version contains.